The fallback rule for Infor M3 in the Claude for Manufacturing plugin works one input at a time. If M3 cannot provide an input, the skill is told to use the fallback it already has for that input when the ERP is not connected, and to state in its output which input fell back and why. All other ERP inputs still come from M3. If an M3 tool call returns an error, the skill is told to tell the user and fall back to a file export.